The files for a customer's credential are in place inside a mobile-app testing agent's sandbox, yet the developer suspects that runs still use the key she exported months ago in the startup script.

With Linked billing, a feature of Claude Platform OAuth (Beta Service), two variables point the Anthropic SDK, Claude Code, or the Claude Agent SDK at the customer's profile. `ANTHROPIC_CONFIG_DIR` names the configuration directory and `ANTHROPIC_PROFILE` is `customer`. Any other credential can take precedence over the profile, so all of them must be unset:

```bash
export ANTHROPIC_CONFIG_DIR=/sandbox/config
export ANTHROPIC_PROFILE=customer
unset ANTHROPIC_API_KEY ANTHROPIC_AUTH_TOKEN CLAUDE_CODE_OAUTH_TOKEN
```

The path is her own choice. `CLAUDE_CODE_OAUTH_TOKEN` belongs to Claude Code, as does the `apiKeyHelper` setting, which she removes too. A leftover `ANTHROPIC_API_KEY` deserves particular care, because some clients send the key instead and Anthropic can bill the operator.